**`bash` is outside the file tool path rules**

The `bash` tool on a self-hosted SDK worker for Claude Managed Agents (beta) is not held to the path rules that govern the file tools. Listing a directory as read-only makes `write` and `edit` refuse paths under it, but that listing places no limit on `bash`. Leaving a directory off the allowed list likewise affects only `read`, `write`, `edit`, `glob` and `grep`. These rules are the working directory, `allowed_roots` and `read_only_roots` (Python names) of `AgentToolContext`, and they serve as a file tool guardrail rather than a sandbox.